**Where a minimized pane appears**

A minimized pane in Claude Desktop's Code tab is a Terminal, Browser, iOS Simulator, or side chat shrunk with **Minimize**. It appears in one of two places. In the session details panel, the cards beside the chat, it sits below the cards and can't be moved or resized. Hiding that panel makes it float in a corner of the chat instead. A floating pane shows its header on hover. Drag the header to move it to another corner, and drag the pane's corner nearest the center of the chat to resize it.